Amara, a graduate student in ecology, joined a lab whose analysis code comes with a page of house rules for coding assistants, saved as AGENTS.md. She starts Claude Code in the repository and wants some sign that it actually took in those rules before she asks it to touch the scripts.

The terminal tells her. When Claude Code opens a project that has AGENTS.md but no CLAUDE.md, it shows this message before a normal turn:

```
no CLAUDE.md found; AGENTS.md loaded
```

The line reports two things: that the project has no CLAUDE.md, and that AGENTS.md was read in its place. That follows from how Claude Code handles such projects, using AGENTS.md as the instructions file when CLAUDE.md is absent. The behavior needs Claude Code 2.1.277 or later, or 2.1.281 or later in some setups such as Amazon Bedrock or with telemetry off.